When a threat involving an AI agent is high-confidence, containment can be automatic, ending the suspicious session and revoking credentials pending investigation. A further step coordinates containment across multiple systems and bases graduated responses on threat severity, using orchestrated playbooks with graduated escalation and SOAR (security orchestration, automation and response) capabilities that automate investigation and response. Anthropic's Zero Trust for AI agents guide names the first level Enterprise and the second Advanced among its tiers of automated response.